**Comparing Mythos against Sonnet on gallery websites**

An art-shipping broker wants an agent that collects crate dimensions from galleries' online inventory pages. Before committing, its developer plans a side-by-side trial of a Claude Mythos model and Claude Sonnet 5.6. The company has accounts on Amazon Bedrock (bedrock-runtime), Claude Platform on AWS and Microsoft Foundry (hosted on Azure).

The trial uses the browser use tool (`browser_toolset_20260801`), which has Claude work webpages in a browser that the application runs. Of the three platforms, only bedrock-runtime lists Mythos models for this tool through the Messages API: Claude Mythos 5.2 and Claude Mythos 5.1. Claude Mythos 5 is not on that list. Claude Platform on AWS and Azure-hosted Foundry list no Mythos model for browser use. Since bedrock-runtime also supports Claude Sonnet 5.6, both halves of the trial can run there.